**Q: I figured I'd run a whole ongoing matter through the Claude.ai chat window. That's what it's meant for, right?**

Not quite. In Claude Chat, each conversation is its own session, so Anthropic's guide to Claude for the legal industry says it suits one-off tasks that fit inside a single conversation rather than ongoing matters.

Claude Chat is the Claude web and desktop app at Claude.ai, also available on mobile. It is a chat interface for conversational drafting, research and analysis, intended for all legal staff. An associate might use it to summarize a deposition transcript or to pressure-test an argument before pulling it into a brief. A question to the model, a research summary or an inline draft all fit well, and Chat is often the first place a new user starts.